**Questions and answers: Meir Amiel and Salesforce's work with Anthropic**

*Who is Meir Amiel?*
He is President and Chief Trust and Infrastructure Officer at Salesforce. His responsibility covers availability, security, governance, and compliance, the trust and infrastructure foundations on which Salesforce's customers depend.

*Where did he discuss frontier AI safeguards?*
Anthropic interviewed him for a claude.com article filed under Perspectives and dated December 18, 2026. Its title is "Salesforce's Meir Amiel on why safeguards belong in architecture."

*What had the two companies done together?*
The article reported close work between the Salesforce and Anthropic security teams on new security and privacy capabilities. The stated purpose was to make frontier AI more practical for enterprise use.

*Is there a financial tie between them?*
Yes. A line at the end of the article states that Salesforce Ventures is an investor in Anthropic.

*Why did Salesforce get involved instead of waiting?*
Amiel tied the decision to more than two decades in which customers have trusted Salesforce with their data. Because of that experience, he said, the company preferred helping Anthropic think through safeguards for frontier models to staying on the sidelines.

*Which workloads did he say remain out of reach?*
Amiel said organizations are still hesitant to bring certain workloads to frontier AI. The causes he gave were highly sensitive data, regulated environments, and especially high trust requirements.

*What did he want to happen next?*
He wanted the trust bar to keep rising in four areas: security, privacy, governance, and customer control. The result he hoped for was that more organizations could use frontier AI capabilities safely and with confidence. "As the stakes get higher, our responsibility is to keep earning that trust," he said.